Rosa runs a two-van plumbing company and spends her evenings on invoices, follow-ups and reports. She doesn't want to move her business into a new system, and she has no time to design automations from scratch.

Small Business, also called Claude for Small Business, is a plugin listed in the Claude marketplace for owners in her position. It supplies 43 pre-built, ready-to-run workflows for running and growing a business, and they operate inside the tools the owner already uses, so Rosa can keep her current software. She has two ways to start a job: describe it in plain English, or run a command such as `/monday-brief`. Either way, Claude does the work. To begin, she installs the plugin and asks Claude to help her get onboarded.